"Slow down and try again" is all that a flashcard generator for chemistry students does when the Claude API answers 429 `rate_limit_error`. Sometimes that clears the failure, and sometimes it doesn't, because five situations can produce this status:

1. The organization hit a rate limit.
2. The organization reached its usage tier's monthly spend cap. This 429 has no `retry-after` header and keeps failing until access resumes.
3. A spend limit on the Claude Code workspace was reached.
4. Usage climbed sharply, which can trigger ramp limits even while traffic is under the rate limits.
5. The organization used up its share of time for compiling JSON output schemas, shown by the error code `schema_compilation_rate_limit_exceeded`. Retry later or send fewer different schemas.

The developer adds a check of the error code, which tells the spend cap apart from a rate limit.